**Visibility of Claude Tag's replies in a private channel**

Replies from Claude Tag in a private channel are visible only to that channel's members. When a member asks @Claude to run a sensitive task there, such as finance or legal work, the answer appears inside the channel, and people outside the member list cannot see it. This follows from the general rule that a private channel's boundary applies to Claude in the same way it applies to people.